What did an edit to a Claude Code agent proxy credential involve? The Compliance API event for the edit lists the included settings by name, "display_name" or "host_constraint", in `updated_fields`. The credential's name as it stands afterward is in `display_name`. Host name patterns show up in `host_constraint` only if the edit changed them, capped at 100 entries, with the boolean `host_constraint_truncated` flagging a configured set larger than that. The event is `ccr_agent_proxy_credential_updated`, returned by `GET /v1/compliance/activities`.